A solutions consultant named Arjun is documenting which tool calls fire after a rep approves changes for a supporter who switched employers. The watchlist skill in the partner-built Common Room plugin (anthropics/knowledge-work-plugins) names three tools for approved writes. commonroom_update_object updates a moved champion's title and company, and it also adds contacts or accounts to a segment. commonroom_create_object creates the champion as the alternative to updating one, and the skill saves the new company if it isn't in Common Room. commonroom_create_segment creates the segment if needed. For the account that lost the champion, the skill adds a note with commonroom_create_object, using objectType Note and the organizationId, and the note says only what the data shows, with dates. Arjun should record one condition for all of these: they cover only the rows the seller picked and approved.